**Q: Before I connect anything, let me check my understanding. Flexpa's Claude connector doesn't change my health record, and I can cut off its access later if I decide to. Correct?**

Yes, both points match what Flexpa states. Its listing in the Claude marketplace says: "Flexpa never writes to your record, and you can revoke access at any time."

The first half means that the connector retrieves your health record for review and makes no additions or edits to it. The second half means that the authorization you give at the start is not permanent, and you can withdraw it whenever you choose. Access begins with you as well, since Flexpa retrieves the record only after you authorize it.